Developers who already book meeting rooms by typing a terminal command can let Claude Code issue that command for them on their own machines:

```
rooms book --people 6 --at 14:00
```

No new software is required, since the tool exists. When everyone who needs the system works only in Claude Code on their own computers and such a command is already available, the option to pick is the system's existing command line tool, or CLI.